**Choosing a target for a Plugin's installation setting in Claude Enterprise**

An administrator of a Claude Enterprise organization without HIPAA readiness enabled can change an installation setting through the Plugins API call `POST /v1/organizations/plugins/{plugin_id}/installation_settings/{target}`. Four questions settle what to send.

**Does the organization own the Plugin?** Only then does the call apply. If a member owns it, the Plugin has shares rather than installation settings, and the request comes back as 404.

**Is the change for everyone or for one group?** The endpoint writes either the setting for the whole organization (the `organization` target) or the own setting of one RBAC Group (that group's ID as the target).

**Should the Plugin keep following its marketplace's default?** If so, leave the `organization` target unwritten. Once that target is written, the Plugin stops inheriting the marketplace's default, and this holds even when the value sent equals the default. Suppose a marketplace's default is `available` and an administrator writes `available` to `organization` just to be explicit. The values match, yet the inheritance ends.

**Which value should the target hold?** The body parameter `installation_preference` takes `required`, `auto_install`, `available` or `not_available`.

One rule can look as if it contradicts the marketplace case: writing the value that a target already holds of its own changes nothing. The words "of its own" resolve it. An inherited default is not the target's own value, so the first write to `organization` has an effect. Sending that same value a second time has none.